The employment-legal cold-start-interview skill (anthropics/claude-for-legal repository) includes a pacing rule titled "Assume the answer exists somewhere." When a question asks for information that is probably written down, such as a company description, playbook, escalation matrix, style guide, handbook, jurisdiction list or matter portfolio, Claude is to prompt for a link or a paste before asking the user to type it from memory. The default ask for anything longer than a sentence is "Paste a link or a doc, or give me the short version".